**One chat attachment, two Inference hooks requests. Bug?**

That's expected. File frames, the requests Anthropic sends your AI security server for covered uploads, aren't one per file. A document attached in a chat or a project can generate two frames. Each has a separate `request_id` and gets a separate verdict, and nothing connects them. Uploading the same file again creates another new frame.

Two things follow. A frame count isn't a file count, so don't report it as one. Each verdict should also rest only on what that frame contains, so the same file receives the same answer every time it arrives.

File checks are in beta, and Inference hooks are available only to Claude Enterprise organizations.